**I'm new to administering Claude. Some of our teams should be able to use the phone app and others shouldn't. Is there a way to treat groups differently?**

On a Claude Enterprise plan, there is: the mobile app restriction can also be set for each custom role. The mobile app restriction is the setting that controls whether members reach your organization from the Claude mobile apps, and its options are No restriction, Block unmanaged apps, and Block all mobile apps. Owners on both Team and Enterprise plans can set it for the organization, while setting it per custom role is an Enterprise capability.